**The `touch ~/sandbox-probe` test for Claude Code Bash sandboxing**

`touch ~/sandbox-probe` is a probe that shows whether Claude Code's Bash sandbox blocks writes outside the project. In a terminal, open a project folder other than your home folder and start Claude Code:

```bash
claude --permission-mode manual
```

Ask Claude to run the probe, then approve it:

```bash
touch ~/sandbox-probe
```

Under a working sandboxing policy the command fails. Linux and WSL2 report `Read-only file system`, and macOS reports `Operation not permitted`.